Isaac is building an agent that reviews the interactive panels of MCP tools. The agent must know in advance where the testing UI is listening, where the panel itself is served, and which token to present, and no browser window should pop open on its own.

For automated review of MCP Apps, which are tools carrying a UI widget, he launches the web MCP Inspector once, bound to loopback only:

```bash
TOKEN="$(openssl rand -hex 24)"
HOST=127.0.0.1 CLIENT_PORT=6274 MCP_SANDBOX_PORT=6275 \
MCP_AUTO_OPEN_ENABLED=false MCP_INSPECTOR_API_TOKEN="$TOKEN" \
mcp-inspector --web &
```

`HOST=127.0.0.1` keeps it on loopback, `MCP_AUTO_OPEN_ENABLED=false` turns off auto-open, and `MCP_INSPECTOR_API_TOKEN` pins the session token to the value Isaac generated. Pinning `MCP_SANDBOX_PORT` keeps the widget's address explicit: the app's UI is served from a separate sandbox port, here `6275`, and the automation needs to know where that is.